Archiving a session and deleting it send different notifications in Claude Managed Agents, where webhooks are in beta. Archival counts as termination and arrives as `session.status_terminated`, the same event that an unrecoverable error produces. Permanent removal arrives as `session.deleted`, and a follow-up `GET` has no session to return. A lesser change, such as editing the session's configuration or name, shows up as `session.updated`.